To keep testing affordable, a marina-booking startup cut the 180 test messages for its Claude-powered berth-request parser down to the 45 most telling ones. Now a teammate wants to chart round six's score on those 45 beside the launch score measured on all 180.

The chart would mislead. A score on the trimmed subset and a score on the full set describe different populations, and the Claude API skill's eval-building workflow keeps them out of the same comparison. Once an eval is trimmed to its top K cases, here 45, the schedule is:

1. Run the full set once on the baseline.
2. Run only the K cases in every iteration round.
3. Run the full set once on the winner as confirmation.

Round six is compared with other 45-case scores, and the winner's 180-case score with the baseline's 180-case score.